Error states, empty states and boundary conditions are edge cases that a feature's user stories should cover, along with different user types when several personas are served. Every story follows the pattern "As a [user type], I want [capability] so that [benefit]". A meaningful user type is specific ("enterprise admin", not just "user"), the capability describes the aim instead of the method, and the benefit gives the value delivered. The stories are grouped by persona and ranked by priority. These guidelines come from write-spec, a skill in Anthropic's product-management plugin.